**Choosing an output format for a message thread**

Decide on the shape of Claude's structured replies before a thread conversation begins. With the SDK helper for Claude API message threads (beta, server-held conversations), the output format is given at helper creation and stays the same on subsequent turns. Each SDK has its own way of handing back the parsed value. For Python and TypeScript code, the method to call is `thread.parse(...)`.